# Design note: which fields to log for Managed Agents webhooks

A team building a dashboard of agent activity wants one log line for each webhook request that Anthropic sends about its Managed Agents sessions on Claude Platform. A request offers two places to read from: the HTTP headers and the JSON body. The body is an envelope whose top level holds `type` (set to `"event"`), `id`, `created_at`, and a nested object called `data` with the event details.

Some values describe the event, meaning the state change, and one describes the delivery attempt, meaning the particular POST.

| Question | Where to read it |
|---|---|
| Which event is this? | Top-level `id`, or the `webhook-id` header |
| When did the event happen? | `created_at` in the body |
| When was this attempt made? | `webhook-timestamp` header |

**Identity needs one column.** The `webhook-id` header and the body's top-level `id` are the same value, such as `whe_9d5c1f7e...`, so storing both adds nothing. Since a retry keeps that value, the dashboard groups log lines by it and counts each group as a single event.

**Time needs two columns.** A timeline of what the sessions did should sort on `created_at`, for instance `2026-03-18T14:05:22Z`, because it marks the moment of the event. Reading it as a send time would be a mistake. Questions about when Anthropic tried to reach the endpoint are answered by `webhook-timestamp`, which is the clock for the attempt.